`Cleanup()` is the teardown pattern in the Windows Meeting SDK authentication guide of the Zoom plugin for Claude (`anthropics/knowledge-work-plugins`). If the global auth service pointer `g_authService` is set, it destroys the service and resets the pointer to `nullptr`. It then shuts down the SDK with `CleanUPSDK()`.

```cpp
void Cleanup() {
    if (g_authService) {
        DestroyAuthService(g_authService);
        g_authService = nullptr;
    }
    CleanUPSDK();
}
```

The guide's `main()` calls it when `AuthenticateSDK` fails, when `WaitForAuthentication` fails, and once more before a successful exit.